`BaseTool` and `BaseModel` classes aren't accepted in the `params` of a Message Batch request in the Claude API Ruby SDK. `params` is the hash of message parameters inside each item of `requests:`, and it expects hashes where those classes might otherwise go. When a class already describes the needed shape, call `.to_json_schema` on it and use the schema in the hash.

```ruby
schema = Recipe.to_json_schema # Recipe is your own BaseModel class
```